Cabinetmakers using a workshop app get good cut lists only when they remember to restate the shop's rules: blade allowance, grain direction, how offcuts are labeled. New hires forget, and plywood gets wasted.

The rules fit a skill in Claude Managed Agents. A skill is a reusable, filesystem-based resource holding domain expertise: workflows, context and best practices. It loads on demand, and the agent uses it automatically when it is relevant, so the same guidance need not be supplied in each conversation. A prompt is different: it gives conversation-level instructions for a one-off task, such as "cut list for a 900 mm vanity."

The developer creates the shop rules as a custom skill through the Skills API, then lists it in the `skills` array when creating the agent:

```json
{ "type": "custom", "skill_id": "skill_abc123", "version": "latest" }
```